**`HTTPS_PROXY` and `HTTP_PROXY` with Claude Code Bash sandboxing**

The `HTTPS_PROXY` or `HTTP_PROXY` environment variable routes Claude Code's sandboxed Bash traffic through a corporate proxy. Its value must be an `http://` or `https://` URL:

```
HTTPS_PROXY=http://proxy.example.com:8080
```

With the variable set, the sandbox network proxy, the component that filters which hosts sandboxed shell commands can reach, still does its check first. It compares each host with the allowed and denied domains, then passes the allowed traffic on through the corporate proxy.